# Deciding whether an MCP tool should declare an `outputSchema`

This decision guide follows the mcp-builder skill's Node/TypeScript MCP Server Implementation Guide (SDK v2), in the anthropics/skills GitHub repository. An `outputSchema` describes the shape of a tool's `structuredContent`, the structured data that a Model Context Protocol (MCP) tool result can carry.

**Does the tool always return JSON?** If so, it can declare an `outputSchema`. With v2 of the MCP TypeScript SDK, the declaration is binding: each successful result has to include `structuredContent` that matches the schema, and otherwise the SDK swaps the result for an output validation error.

**Can the tool also answer in Markdown?** Then leave `outputSchema` off. The guide has a tool in Markdown mode return nothing but the Markdown text, so such a result has no `structuredContent` to satisfy a schema. Its advice is to declare `outputSchema` only on tools whose output is always JSON.

**Where does the structured data come from?** Build it from the schema. The `outputSchema` that the SDK advertises disallows extra fields, so the guide suggests a call such as `UserSchema.parse(raw)`, where `raw` is the upstream data. The same call validates that data.

**What goes in the text block?** According to the guide, the MCP spec says a result with `structuredContent` SHOULD also carry the same data serialized as JSON in a text block. In JSON mode, the tool returns the data as `structuredContent` and uses its `JSON.stringify` as the text.

Both outcomes appear in the guide's complete example, a single file with two sample tools that serves stdio and Streamable HTTP. `example_get_user` demonstrates an `outputSchema`, while `example_search_users` demonstrates the two output formats along with pagination and the character limit.